Priya runs a small bakery supply business and has to decide whether to take on her first wholesale contract. Nobody she knows has made that move, and she would like to hear from several people who have before she commits. She already does her planning in Claude and wonders whether something there could help.

One option is SuperMe, a connector listed in the Claude marketplace. Its listing page has an "Add to Claude" button, which is how she would add it. SuperMe describes itself in one sentence: "Ask people who've been there, get multiple perspectives, and make better decisions about your work." That description matches Priya's need on each count: she wants experienced people, more than one view, and a sounder decision about the contract. The listing also says that SuperMe brings the people and knowledge a user trusts into the tools where that user already works.